Among its ten tools, the Flourish Connector for Claude has five whose names use list or get. The list pair is `flourish_list_templates` and `flourish_list_visualisations`. The get trio is `flourish_get_template_details`, `flourish_get_visualisation_data` and `flourish_get_visualisation_settings`. Of these five, two names refer to templates and three refer to visualisations. The connector is the Claude marketplace plugin that creates interactive charts in a user's Flourish account.